**Does max_tokens need to change when effort goes up?**

*New to this. I sized my output limit while testing at `medium`. Now I want `max` effort for harder problems. Leave the limit alone?*

Revisit it. Effort controls how readily and deeply Claude reasons under adaptive thinking, the mode with no fixed thinking budget. At `high` and above, meaning `high`, `xhigh` and `max`, Claude is more likely to use all of `max_tokens`, so a value that was comfortable at `medium` may leave too little room. This matters especially at `max`, where thinking has no length limit apart from `max_tokens` itself. Give the limit headroom, then check `output_tokens` and `output_tokens_details.thinking_tokens` in the response's `usage` on real requests to see how close you run to it.